**"Request too large" after attaching many files**

Gloria, a grants specialist, has been reviewing applications in one long Claude for Government conversation. She attaches several more large files, sends her message and gets "Request too large". Sending the same message again changes nothing.

Her request went over the size limit for a single request. Release 2026.10.14.1 of Claude for Government changed the error for that case: a chat or token-count request over the limit began to receive a 413 `request_too_large` error, whose "Request too large" message says to start a new conversation or send fewer or smaller attachments.

Gloria can follow either remedy: open a fresh conversation for the remaining applications, or attach fewer or smaller files. A developer on her team who handles chat or token-count errors in code should look for status 413 and `request_too_large` for this condition.